Global endpoints are the recommended choice for calling Claude on Amazon Bedrock (`bedrock-runtime`). They send each request dynamically to regions that have available capacity, and they provide maximum availability and uptime. No pricing premium applies to them. They work best for applications whose data residency is flexible. A model ID with the `global.` prefix selects this endpoint type, on models that offer it.